**We're doing a gradual rollout, so a live conversation could hop between Claude Haiku 4.5 and Claude Haiku 5.5 in either direction. Is the reasoning preserved both ways?**

No, the two directions differ. A conversation that moves from Claude Haiku 4.5 to Claude Haiku 5.5 keeps its reasoning. The reverse hop loses some of it: Claude Haiku 4.5 can't read the thinking blocks that Claude Haiku 5.5 produced, so the API drops them from requests addressed to Claude Haiku 4.5. No error is returned when that happens, which means a rollback to the older model won't show up as a failed Messages API call. In both directions, keep sending the conversation's whole history on each request.